Marisol runs a small catering business. Before each event she pastes her menus, supplier lists and past client notes into a chat with Claude, then retypes the same steps for turning it all into a quote. She is mixing two jobs that the Claude apps handle with two features that work together.

The menus and notes belong in a Project, a knowledge hub whose uploaded files Claude draws on in every conversation inside that project. The quoting steps belong in a Skill, a folder of instructions, scripts and resources that teaches Claude a repeatable task. The project supplies the "what," meaning the information, and the skill supplies the "how," meaning the process. Marisol uploads her reference files to a project, then starts a new chat and asks Claude to create a quoting skill. Skills need Code execution and file creation enabled.